Dynamic workflows in the Claude Managed Agents beta, where an agent-written program runs many agents in the background, match three shapes of work: many pieces, parallel effort, and long tasks that should complete sooner. Typical jobs are audits, migrations, deep research and cross-checking. Cost needs attention, since every agent in a run uses tokens. Set a session budget to cap the session's spend, runs included. The budget amount is expressed in cents, so "500" means $5.